Claude Desktop connected to Claude for Government uses the same user accounts as the Claude for Government portal. Before deployment, two conditions should be confirmed with tenant administrators for every user. First, a routing rule must cover the user, which is what lets that person sign in. Second, the user must have a seat tier with at least one model enabled. The check applies to the deploying administrator's own test account as well.